His colleagues' decks switched to the company look once an owner set it for everyone, but Malik, a recruiter, still gets an older style on his laptop. An organization's default design system in Claude (its saved colors, type and components) is already selected when teammates start a deck or a design. It doesn't replace a design system that someone has already picked on the same device, which is Malik's case.

The chip under the message box is the place to look when Claude didn't use the expected design system. Malik selects the company's one in + > Design system. If the chip reads **No design system**, none is selected.

He can also choose that state on purpose, say for an unbranded draft, by clearing every checkbox. Design systems are in beta on Pro, Max, Ultra, Team and Enterprise plans.